**When a reply from Claude looks made up**

A wrong answer from an AI chat can feel like an attempt to deceive. More often it is a side-effect of what the model had to work with: a needed detail was absent, wrong or poor. If Claude's training doesn't cover the question, the person asking can supply the relevant details along with it, which can noticeably ease the task. That supplied material is called context, and gaps or errors in context are the usual reason a large language model gets something wrong.